**Turning off dynamic filtering for Claude web search**

Dynamic filtering depends on code execution, and it is eligible for neither HIPAA readiness nor zero data retention, whether Legacy or Enterprise Frontier Safeguards (beta). Adding the following field to the tool in a Messages API request disables it:

```json
"allowed_callers": ["direct"]
```

The setting matters from `web_search_20260209` onward, because those versions filter dynamically by default and so start out ineligible. The web search tool (`web_search`) itself is marked "Yes" for both arrangements.